**Q: I just installed the ai-governance-legal plugin and haven't filled anything in. What happens if I try vendor-ai-review now?**

If the practice profile at `~/.claude/plugins/config/claude-for-legal/ai-governance-legal/CLAUDE.md` still contains `[PLACEHOLDER]`, the vendor-ai-review skill in anthropics/claude-for-legal tells Claude to point out that the profile isn't configured and offer two choices. One is to run the cold-start interview, described as taking 2 minutes, which configures the profile so that the review is tailored to your positions:

```
/ai-governance-legal:cold-start-interview
```

The other is to say "provisional", which gets a review of the vendor's AI terms against generic defaults, with the output tagged as provisional so you can see what the skill does before committing.